Hannah, an engineering manager, has a GitHub token with broad rights left over from another project. She plans to reuse it for Claude's sessions, having heard that the company proxy stops dangerous GitHub actions.

It stops only some. The self-hosted Agent Proxy, in public beta, refuses known github.com REST API requests that fetch tokens or secrets, delete a repository or organization, or grant lasting access. It sends the saved credential along with other requests to github.com, and those include changes to settings, branch protection and webhooks. With the broad token, a Claude Code session could alter the protection on her main branch.

Hannah should issue a token with the fewest permissions the work needs. For any further policy, such as refusing webhook changes, she uses a request hook on the proxy.